The `sshConfigs` key in Claude Code's managed settings gives every Claude Desktop user a saved SSH connection. An admin adds one entry per connection:

```json
{
  "sshConfigs": [
    {
      "id": "shared-dev-vm",
      "name": "Shared Dev VM",
      "sshHost": "dev.example.com"
    }
  ]
}
```

Deployed connections are not a restriction. Users can add their own `sshConfigs` entries to `~/.claude/settings.json`, so limiting the hosts that Desktop connects to takes the `sshHostAllowlist` key. These steps are for users who sign in with a Claude account.